**What options will Claude give me for a menu that doesn't fit on smaller screens?**

Anthropic's article "Build responsive web layouts" (October 10, 2025) lists three approaches Claude can suggest once asked to analyze the navigation structure:

- converting the navigation to a hamburger menu at a breakpoint
- adjusting padding and font sizes to prevent wrapping
- restructuring the navigation hierarchy so it needs less horizontal space

No single one is presented as the default. The article says the solution depends on the cause: whether the navigation has too many items, items that are too wide, or container constraints that don't flex properly.